**`org_hipaa_artifacts_terms_accepted` in the Compliance API**

`org_hipaa_artifacts_terms_accepted` appears in the Claude Compliance API activity feed (`GET /v1/compliance/activities`) when an owner of the organization accepted the terms for using artifacts with the HIPAA configuration enabled. Two string fields identify the accepted terms. `terms_content_hash` is the SHA-256 digest of the terms, written in hex. `terms_version_label` is the version label of those terms, for example "2026-10-02".